Each afternoon Dana, a project coordinator, has Claude go through information from the team's tools and work out what needs changing. Then she switches windows and makes every change by hand. She has assumed that linking Claude to an outside tool only ever lets it look.

Interactive Connectors are the type of Claude connector that closes this gap. A connector links Claude to an external tool or data source, and an Interactive Connector lets Claude take actions in that tool in addition to reading data from it. When Dana asks her Claude Enterprise administrator for help, she should say that she wants Claude to act in the tool as well as retrieve from it, and ask for Interactive Connectors by name.